**Custom HTTP client in the Anthropic Ruby SDK?**

*Python has `http_client`. What's the Ruby equivalent? I can't find one.*

The Ruby SDK doesn't let you replace the HTTP client when you create the client. It is the exception here. Python offers `http_client`, TypeScript offers `fetch`, Go offers `option.WithHTTPClient()`, and C#, Java and PHP have settings of their own. What Ruby gives you is a `proxy` option on `Anthropic::Client.new`.

If the reason you wanted a custom client was to log or alter traffic, SDK middleware covers that need in Ruby. Middleware is code that can inspect or replace a request on its way out and the response on its way back. Register it at client creation with `middleware: [first, second]`, and forward each request with `call_next.call(request)`.